Before sending a request, a genealogy app estimates its size: a large family archive plus one short question. The developer compares that estimate against the Claude Messages API response and finds `input_tokens` reporting 50, when the estimate was about 100,000.

Prompt caching splits the input across three `usage` fields, and `input_tokens` holds only what follows the last cache breakpoint. The full figure is their sum:

```text
total_input_tokens = cache_read_input_tokens + cache_creation_input_tokens + input_tokens
```

Suppose the archive is 100,000 tokens read from the cache, nothing new is written, and the question after the breakpoint is 50 tokens. Then `cache_read_input_tokens` is 100,000, `cache_creation_input_tokens` is 0, and `input_tokens` is 50, for 100,050 total input tokens processed. That sum is the value to check the estimate against.